**Q: When I create a dream, can it write into the memory store I gave it, or does it have to make a new one? Java SDK.**

Either outcome is possible. Anthropic Java SDK 2.54.0 (2026-08-13) added `output_behavior` to dream creation. This setting chooses between two results: creating a new memory store, or updating the input store (the memory store you supplied) in place. Pick the in-place behavior when you want the supplied store itself to change, and the other when you want the output in a separate store.

Support for dreaming had arrived earlier, in Java SDK 2.49.0 (2026-07-16), so versions from 2.49.0 through 2.53.0 have dreaming without `output_behavior`.